Kofi, a data analyst, gets answers from Claude in team Slack channels every day. He connected his Claude account, yet messaging Claude privately in Slack doesn't work for him, while it works for the developer sitting next to him.

The likely difference is their seats. In Claude Tag, available on Team and Enterprise plans, a one-to-one DM from a member who has connected a Claude account runs on that account and bills to that person's seat, not to the organization's usage balance. For the DM to work, the person needs either a seat that includes Claude Code or, on the Enterprise plan, Cowork access on a **Standard** seat or a usage-based **Chat** seat. Kofi should check which seat he holds. An Owner can also turn off DMs for the whole organization, but that would affect his colleague too.